Prompts, Resources, and Tools are the three server primitives in version 2026-07-28 of the Model Context Protocol (MCP) specification. A primitive is a building block that a server offers for adding context to a language model. Prompts are pre-defined templates or instructions, Resources are structured data or content, and Tools are executable functions.